When an owner login in the anthropics/claude-plugins-community marketplace resolves to one GitHub account id while the committed baseline (the stored map from logins to account ids) records another, all entries under that owner must be reviewed before they are bumped again. The `owner-liveness-sweep` action labels this mismatch `identity_changed`. Among the six classes that the sweep detects, it alone fails the run; the other five are either reported or info-level.